**Q: I'm new to Zoom chat apps. I assumed that only the write version of the notification scope would be tied to sending app notifications. Is that how it's listed?**

No. In the classic OAuth scope reference that comes with the Zoom plugin in Anthropic's knowledge-work-plugins repository, both notification scopes are associated with the "Send app notifications" API. The read scope, `app:notification:read`, is described as "View chat app notification". The write scope, `app:notification:write`, is described as "View and Manage chat app notification". Despite the different descriptions, each one lists that single API and nothing else. You will find the pair under the category Special&ChatBot.